A design option that exceeds its envelope, lacks a mandatory certification or fails a pass/fail load case has violated a hard requirement, and giving it a poor score would be the wrong treatment. Such an option is disqualified. One illustration describes an Option D measuring 412mm against a 400mm envelope constraint, with the wording "This is disqualifying, not a scoring penalty." The rule and the example come from the trade-study-report skill in the Claude for Manufacturing plugin.